**Q: Is it true the compiler caught only two cross-file errors in the Claude Code Migration Kit's toml port?**

A: Yes, exactly 2. In Steps 3–4 of Run 1 (toml 0.10.2, Python to TypeScript, 2026-06-10), 5 files were translated against the amended rulebook. The TypeScript compiler, tsc, ran in-loop, which dissolved Step 4 into Step 3 as the kit documents. One error was a duplicated type alias. The other was a callback signature narrower than the Python code's duck typing. Both were fixed in one referee round. The run notes add that the queue runner reported burndown during this stage and that `verify` confirmed no empty targets.